**Designing persistent classes and relationships in XAF**

One-to-many, many-to-many, and aggregated relationships between entities are part of business model design in a DevExpress eXpressApp Framework (XAF) project, as are creating persistent classes and applying data annotations. Whether the classes are built with XPO or with EF Core, the Claude marketplace plugin Dx Xaf assigns this design work to the skill named `devexpress-xaf-business-model`.